Effort is a setting in Claude's model menu that signals how hard the chosen model should work. At higher effort, Claude thinks longer, makes more tool calls and checks more of its work before answering. At lower effort, Claude takes a quicker, more direct pass and comes back sooner. It is a separate setting from the model choice, which determines the level of capability.